**Q: Struct nesting for a user message, Go, Managed Agents?**

*Have a session ID. Need the exact shape to say "List the failing tests" to the agent.*

In the Anthropic Go SDK, a user message to a Claude Managed Agents session is an event, sent with `client.Beta.Sessions.Events.Send`. The params hold a slice called `Events`. Your event sets the `OfUserMessage` variant, its `Content` is another slice, and the text sits in an `OfText` block:

```go
_, err := client.Beta.Sessions.Events.Send(ctx, session.ID, anthropic.BetaSessionEventSendParams{
    Events: []anthropic.BetaManagedAgentsEventParamsUnion{{
        OfUserMessage: &anthropic.BetaManagedAgentsUserMessageEventParams{
            Content: []anthropic.BetaManagedAgentsUserMessageEventParamsContentUnion{{
                OfText: &anthropic.BetaManagedAgentsTextBlockParam{
                    Text: "List the failing tests",
                },
            }},
        },
    }},
})
if err != nil {
    panic(err)
}
```

If you intend to watch the reply live, open the event stream with `client.Beta.Sessions.Events.StreamEvents` before this call, since the stream delivers only events that occur after it opens.